**From raw data to slides: general claims and customer practice in Anthropic's Excel and PowerPoint webinar**

Anthropic's on-demand webinar "How to transform work with Claude for Excel and Claude for PowerPoint" offers two kinds of material. One is Anthropic's account of what any user can do with Claude in Excel and PowerPoint. The other is a view of what customers at financial firms are doing with Claude.

| | Anthropic's general claim | Customer practice in the webinar |
|---|---|---|
| Who | Anyone | Teams at leading financial firms |
| The work | Moving from raw data to polished, publication-ready outputs | Analyst-grade modeling, formatting and presentation work |
| Claude's part | A thinking partner | Compressing that work |

The general claim comes with a statement about time. Anthropic says that Claude in Excel and PowerPoint helps users deliver publication-quality workbooks and slides "in hours, not weeks."

For the customer side, the webinar features speakers from two firms. RBC Capital Markets is represented by Endri Mani, whose title is Managing Director & Head of Commercial Innovation. D.E. Shaw is represented by Mikkel Krenchel, SVP and Co-Head of Generative AI Business Strategy and Transformation. Anthropic says that viewers will hear directly from customers about delivering analyst-grade outputs with greater speed, precision and quality than before.